**For a rollout checklist: which sessions miss an agent's change to `always_ask`?**

Four groups miss it in Claude Managed Agents on Amazon Bedrock (beta), where `always_ask` makes each tool call wait for approval:

* **Existing sessions.** Archive them and start new ones.
* **New sessions that name an older agent version.** Check the code that starts sessions.
* **New sessions that override the agent's tools.** The override replaces those tools, so it needs `{"type": "always_ask"}` itself.
* **New sessions of a coordinator that lists the agent**, until the coordinator is updated to name the agent's new version.

When updating the coordinator, send its whole list of agents and keep the `version` of each other entry. The existing sessions to archive include those of any coordinator that lists the agent.